**Keeping examples separate from instructions**

A prompt that contains both instructions and sample replies needs a marker showing Claude which text is which. On Claude Platform, you can mark the boundary with labels in angle brackets, called tags. Surround every single sample with an opening and closing `<example>` tag, then surround the full group with an opening and closing `<examples>` tag. Here, the dots stand in for more samples:

```text
<examples>
<example>
Product: House Espresso, ground
Rating: 3 out of 5
Review: Meh.

Fair enough. Tell me how you brew it and I'll point you at a better bag.
Sam
</example>
...
</examples>
```